**`--add-dir`, `--plugin-dir`, and `--mcp-config` with `claude agents`**

Three flags of Claude Code's `claude agents` command, which opens the research preview agent view, load extra resources:

- `--add-dir <path>` grants file access to an additional directory.
- `--plugin-dir <path>` loads a plugin from a local directory.
- `--mcp-config <file-or-json>` loads MCP servers from a config file or a JSON string.

Each flag takes one value per use, so repeat it for several values. The space-separated form, such as `--add-dir a b c`, isn't supported by `claude agents`.

```bash
claude agents --add-dir a --add-dir b --add-dir c
```